# Memo: scoping a dashboard built on the Compliance API Activity Feed

Three panels were proposed for the internal dashboard. Each needs an adjustment before we build it.

**Panel 1: "Most-read files."** The plan counts `claude_file_viewed` activities. That type, like `claude_chat_viewed`, `claude_project_viewed`, and the other `claude_*_viewed` types, is logged whenever a Claude app loads the item from Anthropic's servers, and repeated loads are all kept. It measures app loads and not human attention. Background loading adds entries, cached copies are displayed without any, and the web, desktop, and mobile apps load at different moments. The numbers will vary by platform and will not line up with messages sent or screens viewed. Rename the panel "File loads by Claude apps."

**Panel 2: file names beside each row.** Activities about files, project documents, and artifacts do not name the item. As of September 24, 2026, `filename` and `title` are always `null`, empty, or omitted, and this applies to activities recorded earlier too. The name comes from a second request: send the `claude_file_*`, `claude_proj_doc_*`, or `claude_artifact_version_*` ID to the matching metadata endpoint, using a Compliance Access Key with the `read:compliance_user_data` scope. Deleted items and activities without such an ID cannot be resolved, so the panel needs a fallback label.

**Panel 3: "Current settings."** The feed records saved changes, for example `claude_organization_settings_updated`, where an admin's retention policy edit is a `data_retention_periods` update. Defaults that Anthropic changes leave no activity. Split the panel in two: a change history drawn from the feed, and present values read from the Get effective organization settings endpoint.